**Token storage patterns for Zoom Apps**

The Zoom Apps SDK OAuth reference in the partner-built Zoom plugin for Claude lists four patterns for storing a Zoom App's OAuth tokens and says when to use each. Redis is for multi-instance production servers. A session cookie fits simple single-server apps. Firestore is the option for serverless apps on Firebase. An encrypted database is matched to complex apps that have user accounts.